**Five variables behind any seconds figure**

Model, workload, traffic load, time of day and network all influence how many seconds a latency change removes from a Claude API call. Suppose a manager asks how much faster an application will be once its prompt is shorter. General guidance cannot supply that number, because it depends on those five variables. What general expectations about a latency lever do supply is the direction of its effect, and they should be read as direction only, never as size.